**Stable messages alone don't keep earlier reasoning valid**

Leaving every past message untouched is not enough for a replayed `thinking` block to pass on Claude Sonnet 5.5 or another model with preserved thinking. The tool list and the system prompt are compared as well. All three, the `messages` array, the `tools` array and the `system` prompt, are inputs to the Claude API's preserved-thinking check. Migration work therefore follows whatever code assembles or modifies any of them from one request of a conversation to the next.